A 503 with the code `decider_unavailable` can mean that too many request bodies are already being held for the decider process. The ceiling is 64 MiB at one time, with every body charged at its Content-Length or, failing that, at the `max` given for it. A `need_body` that would cross the ceiling is refused and never placed in a queue. This budget is part of `srt-proxy`, the Anthropic Sandbox Runtime proxy that forwards only what its external decider allows.